**Q: Claude for Manufacturing takes rates in chat, so I can paste an API key the same way?**

No. The plugin's `onboarding` skill accepts a commercial rate typed into the conversation as a setup answer, but it never accepts credentials that way. If a token, password or API key is pasted into the chat, the skill tells Claude to do three things: refuse it, never repeat it, and tell the user to rotate it. If you have already pasted one during onboarding, rotating it is the step the skill directs you to take.